# Decision guide: which commands uninstall Claude Code?

No single command removes every Claude Code installation. The right steps are the ones for the method that installed it.

**Did you use the native installer on macOS, Linux, or WSL?** Delete the binary and the version files:

```bash
rm -f ~/.local/bin/claude
rm -rf ~/.local/share/claude
```

To drop the installer's `PATH` entry as well, look through shell startup files such as `~/.zshrc`. Wherever `# Added by Claude Code's installer` appears, delete that comment and the `PATH` line beneath it.

**Did you use Homebrew, WinGet, or npm?** One command is enough. Homebrew has two casks, so name the one you installed.

| Method | Command |
|---|---|
| Homebrew, stable cask | `brew uninstall --cask claude-code` |
| Homebrew, latest cask | `brew uninstall --cask claude-code@latest` |
| WinGet | `winget uninstall Anthropic.ClaudeCode` |
| npm, global package | `npm uninstall -g @anthropic-ai/claude-code` |

**Did you use a Linux package manager?** Remove the package and the repository configuration.

```bash
# apt
sudo apt remove claude-code
sudo rm /etc/apt/sources.list.d/claude-code.list /etc/apt/keyrings/claude-code.asc

# dnf
sudo dnf remove claude-code
sudo rm /etc/yum.repos.d/claude-code.repo

# apk
apk del claude-code
sed -i '\|downloads.claude.ai/claude-code/apk|d' /etc/apk/repositories
rm /etc/apk/keys/claude-code.rsa.pub
```

The three apk commands take out the package, the repository line, and the key, in that order.

**Does `claude` still start after all that?** The likely explanations are a second installation of Claude Code or a shell alias left behind by an older installer. Find the leftover, and if it is another installation, uninstall it with the steps for its own method.